**I assumed that once an MCP server returns a 401 to Claude Code, I have to log in by hand every time. Is that right?**

Not when your stored login includes a refresh token, which is the credential OAuth uses to obtain a new access token. If an MCP server answers Claude Code's stored token with `401 Unauthorized` and a refresh token is on hand, Claude Code refreshes the token itself and sends the request again. You only have to act when that second attempt is rejected as well. At that point `/mcp` shows the server as needing authentication, and you sign in again by selecting the server in `/mcp` and using its menu.